Workspace archiving on Claude Platform deactivates a workspace and keeps its historical data for reporting. In the Claude Console, open the workspace's **More actions** menu (three dots) and select **Archive workspace**. The action can't be undone. Within seconds, every Developer API key created for that workspace is archived, and keys scoped to the organization can no longer act in it. The Admin API continues to list the workspace's keys, marked as archived.